**Exit code 2 from the eval runner**

If the scaffold's eval runner exits 2 during a `/claude-api hillclimb` session on a Claude-powered app, check whether a hashed file changed since `--approve-harness` last recorded a hash. The candidates are the runner itself, a lockfile next to the runner, a lockfile in the directory the runner was started from, and the files named in `_state.json.harness_paths`. A mismatch between the current and recorded hash produces that code, and the check responsible is the harness-integrity gate.